An engineer inspecting a Go application in an observability platform may want the requests made by the Anthropic Go SDK to show up there. The SDK can supply that data as one span for each request it sends. The spans appear on one condition: the application has registered an OpenTelemetry tracer provider. With the provider in place, they can be sent on to the platform.